To get real evidence from a candidate instead of hypotheticals, an interviewer asks a behavioral question such as "Tell me about a time...". If the role is one where the candidate lacks prior experience in that specific domain, a situational question such as "What would you do if..." is acceptable. This advice appears among the question writing tips in the interview guide reference of the job-post-builder skill, part of Anthropic's small-business plugin.